For work on your own machine, Claude Platform recommends signing in through the browser from the `ant` command-line tool. Expect up to two choices the first time. Members of several organizations select one of them and then a workspace, while members of a single organization just select the workspace. The command that opens the browser for this is:

```bash
ant auth login
```